How much of the benefit of summarizing earlier comes from staying out of a higher price band? Anthropic answered for Claude Haiku 5.5 by recomputing its October 21, 2026 results as if no prompt were billed above the rates for prompts up to 100,000 tokens. The measured $0.00605 USD per request shrank to $0.00206 USD, and the advantage of summarizing at 90,000 tokens shrank to 12%. Both comparisons are against the default trigger of 150,000 tokens for compaction at a token threshold on the Messages API.